A 30% increase in accuracy over the original prompt was one result Anthropic published on October 14, 2024. The model was Claude 3 Haiku, and the multilabel classification test drew on 500 Wikipedia articles and their titles: a sentence was taken at random from an article, and the model matched titles to it. The gain came from refining the prompt with the Anthropic Console's prompt improver.